`Set-AdfsProperties` is the PowerShell command used on the AD FS server when setting up **Auto-connect** (`oauth.autoConnect`), the switch in Claude Desktop 20.10192.0 or later that signs Windows users in to a managed MCP server without a click. It makes AD FS accept the Windows sign-in:

```powershell
Set-AdfsProperties -WIASupportedUserAgents ((Get-AdfsProperties).WIASupportedUserAgents + "Windows NT 10.0")
```

The change reaches beyond Claude Desktop, since other browsers on Windows 10 and Windows 11 can then sign in with the Windows account too.